"What permissions should I request for this key?" asks a developer at a cosmetics brand, whose chat command will both invite new staff to Claude and display the company's teams.

In a Claude Enterprise (claude.ai) organization, the Admin API expects an Enterprise Admin API key whose scope matches each request:

| Request | Scope |
| --- | --- |
| Member and invite `GET` | `read:members` |
| Member and invite `POST`, `DELETE` | `write:members` |
| Group `GET` | `read:rbac_groups` |
| Group `POST`, `DELETE` | `write:rbac_groups` |

Sending invites calls for `write:members`, and displaying teams calls for `read:rbac_groups`. Inviting someone with the `managed` role would add `write:rbac_groups`. The custom-role endpoints accept `read:members`. For reads there is one alternative: a key with the read-only `read:org_audit` scope can call every user management `GET` endpoint.